**Rows, freshness, paging and ownership in one JSON object**

A client parsing a per-user token report from the Claude API finds the usage rows in `data`, the export timestamp in `data_refreshed_at`, the paging state in `has_more` and `next_page`, and an ID such as `org_013FP9SaFPBg7Kw7fetjn6cF` in `organization_id`. When `data_refreshed_at` is null, `data` is empty, and data beyond that timestamp is incomplete. These five fields make up the top level of a 200 response from `/v1/organizations/analytics/user_usage_report`, the legacy Get Per-User Token Usage endpoint, which requires a Claude Enterprise plan and a `read:analytics` key.